**Can I make Claude Code obey the machine's PowerShell execution policy instead of bypassing it?**

Yes. Set `CLAUDE_CODE_POWERSHELL_RESPECT_EXECUTION_POLICY` to `1`, and Claude Code no longer passes `-ExecutionPolicy Bypass` when it launches PowerShell for tool calls, hooks, and status line commands. The machine's effective execution policy then governs those processes. In Windows PowerShell, set it before starting the session:

```powershell
$env:CLAUDE_CODE_POWERSHELL_RESPECT_EXECUTION_POLICY = "1"
claude
```

You can also put it under the `env` key of `~/.claude/settings.json` so it applies on every launch. Keep in mind why the bypass is the default: it lets `.ps1` scripts and module imports work on default-Restricted Windows installs. Group Policy `MachinePolicy` and `UserPolicy` are never overridden by the process-scope bypass, with or without this variable.